Chats and comments from claude.ai/design, the separate Claude Design site, do not move over to Claude and can no longer be read. Anthropic stated this in the Claude changelog on December 14, 2026, the day it closed the site. Projects from the site are handled differently: the Help Center covers how to move or download them before they are deleted.